Marta maintains a small Claude Code plugin for her research lab. It has six simple checks that run when certain events happen, and she wants to see all of them in one place when something misfires.

Those checks are hooks, which Claude Code calls when a matching event occurs. The monolithic configuration pattern fits her case. According to the plugin-structure skill in the plugin-dev plugin (anthropics/claude-plugins-official), this pattern suits 5-10 hooks total, simple hook logic and centralized configuration. One file, `hooks/hooks.json`, holds every definition keyed by event name, and the scripts live in `hooks/scripts/`.

```
hooks/
├── hooks.json
└── scripts/
    ├── validate-write.sh
    ├── validate-bash.sh
    └── load-context.sh
```

The file's shape, with the hook entries elided as `[...]`:

```json
{
  "PreToolUse": [...],
  "PostToolUse": [...],
  "Stop": [...],
  "SessionStart": [...]
}
```